Anthropic access programs don't all work alongside Enterprise Frontier Safeguards (EFS), which is in beta on Claude Platform on AWS. Some can't be combined with it. The Cyber Verification Program is one that can. Tell your Anthropic account team or Anthropic support which programs your organizations use, since a program you already belong to may be one of the incompatible ones.